Call-center agents at a travel agency get suggested replies from Claude while a customer is on the line. The suggestions are good but often arrive after the agent has already improvised an answer.

Claude Platform offers three ways to get faster responses. The first is choosing the model and effort level. Claude Haiku 5.5 (`claude-haiku-5-5`) is rated Fastest in the current lineup, and its `effort` parameter, `medium` by default on the Claude API, controls how deeply it thinks. The second is shaping the prompt. Actual latency depends on prompt length, output length, and thinking effort, so the developer can trim unneeded background and ask for a short reply. The third is streaming the output, so that agents see text as it arrives.

Anthropic's Reduce latency guide covers all three methods.